Aiko, a Mac app developer, asks Claude Code to search her whole home folder for a settings file that her app wrote. The search finds nothing, yet she can see the file herself under `~/Library/Containers`.

The miss comes from a macOS change in Claude Code 2.1.333 (November 30, 2026). Claude's `find` and `grep` began skipping two folders, `~/Library/Containers` and `~/Library/Group Containers`, when searching from a folder above them. Grep and Glob in the desktop app's Code tab were changed in the same way. Her home folder sits above both locations, so an empty result from there does not show that the file is missing. The skip is tied to searches that begin above those folders, so Aiko names the container folder itself as the starting point.